At a small design studio, the morning check-in often stalls while people scroll back through Slack to remember who owes whom an answer. Ingrid, the project lead, wants that list ready before the team starts the day.

A daily standup summary in Claude Tag fits. It is a routine, a job Claude runs on a schedule in a channel, and it posts a morning rollup of open threads and anything waiting on someone. Ingrid sends one message in the studio's channel:

```text
@Claude every weekday at 9am Pacific, post a summary of open threads in this channel and anything that looks like it's waiting on someone.
```

The words "waiting on someone" make the rollup surface actions, not just a recap. She can change the time, but she keeps a timezone in the message because schedules run in UTC.